A half-configured environment does not trigger Workload Identity Federation in the Anthropic SDK. If a container has a rule ID and a JWT but no organization UUID, the argument-free exchange from environment variables stays inactive. A missing `ANTHROPIC_WORKSPACE_ID` has no such effect on activation. The complete set is `ANTHROPIC_FEDERATION_RULE_ID` (an `fdrl_...` ID), `ANTHROPIC_ORGANIZATION_ID` (copied from the Claude Console's Organization page) and one of `ANTHROPIC_IDENTITY_TOKEN_FILE` or `ANTHROPIC_IDENTITY_TOKEN`. This mechanism is the direct environment-variable federation path.